Matter workspaces, the feature of the claude-for-legal corporate-legal plugin that keeps each client's context apart, are off by default. In-house users have one client and run on practice-level context only, so they never see the feature. There are two ways to turn it on: private-practice users get it during the cold-start interview, and it can also be enabled by editing `## Matter workspaces` in the practice-level CLAUDE.md, the plugin's practice profile.